**`schema_enforcement_failed` stop reason (Claude API structured outputs)**

`schema_enforcement_failed` is a value of `stop_reason` in Claude API responses. It relates to structured outputs, the feature that constrains Claude's JSON output, or a strict tool's input, to a JSON schema you supply. On models later than Claude 5.5, this stop reason can tell you that a response failed to match that schema. Such mismatches are rare, but they can occur, so code that uses structured outputs should check the stop reason before it trusts the output.